An Admin API key cannot authenticate a call that manages federation rules in the Claude API. The restriction covers the whole beta group of endpoints beneath `/v1/organizations/federation_rules`: creating, listing, getting, updating and archiving rules, and adding, listing and removing a rule's workspaces. The credential that these calls take is an OAuth access token, and the scope on that token must be `org:admin`.